Imagine a customer pastes a product ID into the chat and asks for that item in the cart. The write is accepted only when that ID has come back from an order or catalog tool during the session. The assistant also will not state the item's price, its availability, or the store's terms unless a tool result in the conversation supplies them. Both constraints are built into the shopping agent of Claude for commerce, an open-source blueprint for building commerce agents on Claude.